The `schedule` tool category, one of the categories a participant can enable in the freeform breakout of Anthropic's Agent SDK workshop, reads a file named `calendar.json` from the breakout's data directory. That file is a JSON array whose entries carry a `date` in `YYYY-MM-DD` format, a `time` in `HH:MM` format, a `title`, an `attendees` array and `notes`:

```json
[{"date": "YYYY-MM-DD", "time": "HH:MM", "title": "...", "attendees": ["..."], "notes": "..."}]
```